**`getCcrEvent` and `getSseLastSequenceNum`**

`getCcrEvent` and `getSseLastSequenceNum` are functions that version 0.3.267 of the TypeScript Claude Agent SDK added to the browser SDK's SSE (server-sent events) transport. Their signatures are:

```ts
getCcrEvent(query, message)
getSseLastSequenceNum(query)
```

Three SSE options came with them in that release: `fromSequenceNum`, `onCatchUpTruncated` and `onDeliveryUpdate`.